Clients of a tattoo studio's booking app write out their idea and attach a reference drawing, and the developer can arrange the two in any order before calling `claude-opus-5-6` on the Claude API. With a free choice, the drawing should go first. Claude vision works best with an image-then-text structure, much as text prompts improve when long documents are placed ahead of the query.

```python
content = [
    {"type": "image", "source": drawing_source},  # base64, url or file source
    {"type": "text", "text": "Describe the style of this drawing."},
]
```

This Python list is the user message's `content`. The ordering is a preference and not a rule. If a client's message alternates between comments and pictures, or the picture has to follow the words, the developer can keep that layout, because images placed after text or interpolated with text still perform well.